Foundation-tier anomaly detection in Anthropic's Zero Trust for AI agents guide consists of threshold-based alerts for obvious deviations, backed by automated first-pass triage. Foundation is the guide's minimum viable security tier. An organization at this level defines thresholds for metrics like API call rates, data access volumes and error frequencies, and alerts when a threshold is exceeded. Every alert is routed through an automated first-pass investigation before a human sees it.